The Claude Tag Sentry connector works by calling Sentry's HTTP API. It is not an MCP server, and it is not a member's personal claude.ai connector. It is added in Organization settings > Claude Tag > Claude's connectors, and it should be paired with the Sentry plugin from Anthropic's plugin marketplace so that Claude knows how to call that API.